A consultancy is building an internal document assistant, and each department has contributed its own packaged know-how: one for proposals, one for invoices, one for slide decks, and many more. The lead developer counts 620 of them and plans to attach the whole library to a single assistant. On Claude Managed Agents, these attach through the `skills` field of the agent object, the persisted configuration that sessions reference by ID. `skills` is an optional, top-level array of skill references, and it holds a maximum of 500. All 620 will not fit on one agent, so she has to pick at most 500 references for it or divide the library between separate agents. An agent that uses no skills leaves the field out, since only `name` and `model` are required.